`"ask"` is one of the values that a Claude Code `PreToolUse` hook can return in `permissionDecision`. `PreToolUse` hooks are user-defined commands that run before a tool call executes. Returning `"ask"` escalates the call to the user for approval by showing the normal permission prompt. The hook exits 0 and prints the value inside `hookSpecificOutput`:

```json
{
  "hookSpecificOutput": {
    "hookEventName": "PreToolUse",
    "permissionDecision": "ask"
  }
}
```